**Q: Set `disableWslSessions` via our bootstrap server. No effect in Claude Desktop. Bug?**

It isn't a bug. The Claude Desktop v4.23118.0 (2026-11-05) release notes stated that `disableWslSessions`, the boolean key that blocks WSL sessions, is read from an MDM profile only. The app ignores a value served by a bootstrap server. It also ignores one served by the Admin Console or written in a local configuration file, so moving the key to either of those won't help.

The key does appear in the JSON shape as `workspace.disableWslSessions`, which can be misleading. For the value to take effect, deploy it through MDM under the name `disableWslSessions`.